`inferenceVertexProjectId` holds the GCP project ID for a Vertex AI connection in Claude Desktop on 3P (third-party). Alongside it are `inferenceVertexRegion`, named "GCP region" in the app, `inferenceVertexBaseUrl`, named "Vertex AI base URL", and `inferenceVertexCredentialsFile`, named "GCP credentials file path". These four managed-configuration keys are in the Connection category, and all of them also work with the Admin Console.